Teaching a single professional task on LinkedIn, through accurate steps and an example that can be reproduced, is the job of one skill in the Claude marketplace plugin LinkedIn Posts Skills - Automations.app. The draft it produces is a practical educational post, and the skill is named `linkedin-educational-howto-post`.